**Decision guide: four risk questions about modernizing with Claude Code**

An engineering leader who is weighing Claude Code for a legacy modernization project can compare common concerns with what Anthropic claims on its code modernization page. Each answer below is Anthropic's own description of the product.

**If the concern is losing control to an automated tool:** Under the heading "agentic transformation," Anthropic says Claude Code keeps humans in the loop while it performs dependency mapping (tracing which components rely on which) and helps with incremental refactoring strategies. Incremental refactoring restructures code step by step instead of all at once.

**If the concern is replacing the current toolchain:** Anthropic describes Claude Code as "made for enterprise." It integrates with the CI/CD pipelines, version control systems and development workflows that an organization already has, and Anthropic says it does so while ensuring enterprise-grade security and compliance. A CI/CD pipeline is the automated sequence that builds, tests and releases code.

**If the concern is that refactored code will go unverified:** Automated testing and validation is one of the uses that Anthropic lists. Claude Code can, according to the company, find where test coverage is missing, create unit tests for code that has been refactored, and help write regression tests, which catch changes that break previously working behavior.

**If the concern is vulnerabilities or embedded compliance rules:** Anthropic's description of security and compliance updates has two parts. Teams use Claude Code to identify and patch vulnerabilities, and the regulatory compliance patterns that are embedded in the legacy system are maintained while they do so.